Telling a user how a run ended or what it cost needs no look at the agent's plan, and neither does tracking the run as it goes. The picture changes if identical jobs give inconsistent output, if a phase opens and no thread appears under it, or if the agent's system prompt was just edited and this is the first run since. Each of these justifies spending a paid turn to have the agent print the plan, known in Claude Managed Agents (beta) as the dynamic workflow.